**Output that doesn't match the schema on Claude Sonnet 5.6**

Output that fails validation against your schema is a case to handle in code after switching to Claude Sonnet 5.6, no matter which Sonnet or Haiku model came before. Before switching, also strip any nonstandard keywords out of the schemas. These two items concern Messages API applications that use structured outputs or strict tools. That group includes code that adopts strict tools during the migration as the replacement, alongside `auto`, for forced tool use.